A Windows or Linux user of Claude Code in the Claude Desktop app who has only the Mac shortcuts at hand can translate them. Where the Mac version uses Cmd, press Ctrl. Where it pairs Cmd with Option, press Alt alone, so Cmd+Option+0 is Alt+0. Where it pairs Cmd with Ctrl, press Ctrl+Alt. Combinations that begin with Ctrl, such as Ctrl+Tab for switching between sessions, are identical on macOS, Windows, and Linux in the Code tab.